**Q: curl one-liner to resume a paused Managed Agents deployment? Direct Anthropic API, API key auth.**

Set `DEPLOYMENT_ID` and `ANTHROPIC_API_KEY`, then call the beta Unpause Deployment endpoint of the Claude API:

```bash
curl https://api.anthropic.com/v1/deployments/$DEPLOYMENT_ID/unpause \
    -X POST \
    -H 'Content-Length: 0' \
    -H 'anthropic-version: 2026-10-21' \
    -H 'anthropic-beta: managed-agents-2026-04-01' \
    -H "Authorization: Bearer $ANTHROPIC_API_KEY"
```

The request carries no body, which is why the method is set explicitly with `-X POST` and the `Content-Length` header is 0. Your API key travels as a bearer token in the `Authorization` header. On success, the endpoint responds with status 200 and the deployment as a `BetaManagedAgentsDeployment` JSON object.